Controlled randomness is part of how a Claude model, such as "claude-haiku-4-5", selects words during generation, the stage of Anthropic API request processing that produces output text. An output layer calculates a probability for each possible next word, but Claude doesn't always pick the one with the highest probability. It mixes probability with controlled randomness to create natural, varied responses.